**If I hand `sessions.create` just the agent ID as a string, that locks the session to the agent as it was when I first made it, correct?**

No. In Claude Managed Agents, agents are versioned, and the string shorthand (`"agent_abc123"` or `agent.id`) selects the agent's latest version. To get a specific version, pass an object with `type: "agent"`, the `id` and the `version`. In TypeScript:

```ts
// Latest version
await client.beta.sessions.create({
  agent: agent.id,
  environment_id: environmentId,
});

// Pinned version
await client.beta.sessions.create({
  agent: { type: "agent", id: agent.id, version: agent.version },
  environment_id: environmentId,
});
```

Choose the string when new sessions should pick up the newest version, and the object when they must run a version that you name.